**Marking a user profile as eligible for EFS**

Marking as eligible is the onboarding action for an end customer whose user profile exists already. In Enterprise Frontier Safeguards (EFS, beta) on Claude Models on Google Cloud (Google managed), every end customer has their own profile, with an ID starting with `uprof_` that the platform sends on each request made for them. The standard flow creates a profile and marks it in one call. If the customer has one, the platform skips creation and marks the existing profile as eligible.